The working chronology template in the chronology skill of Anthropic's claude-for-legal litigation-legal plugin places a caution under its title. It states that the significance tags (🔴 Key, 🟡 Relevant, ⚪ Background) and the privilege flags (🔒) are first-pass reads. They require `[SME VERIFY]`, the marker for points needing counsel's judgment, before they are used in any external work product. The caution names briefs, a statement of facts (SoF), a board memo and an outside counsel deliverable as examples.